**Q: My project has lots of moving parts, and I work on them in bursts. I figured Claude was for one-off questions. Is it any use for longer, ongoing work?**

Claude, the AI assistant made by Anthropic, is useful for more than one-off questions. You can come back to different pieces of a project and pick up right where you left off, which suits working in bursts. From there, you can build your new ideas into something you're proud to share.

Anthropic's Claude 101 course on Claude Academy gives this as one example of collaborating with Claude on a work project. The course as a whole teaches what Claude can do and how to work with it on goals like yours.